**Why the same request can get two different AI answers**

Suppose a person asks a generative AI model for sources, an author and exact figures, then opens a new conversation and repeats the request word for word. The two replies may not match. This difference comes from the way the model generates text, predicting what tends to come next. In Claude Academy's lesson on Next Token Prediction, the name given to the cause of these differences is sampling.